To cover `hooks/register.ts` in a Claude Code mod, a developer writes `register.test.ts`, and for `hooks/git/` the file is `git.test.ts`. Each such file has imports, a statement of the tier the mod loads in, and a single `describe` carrying the same name:

```ts
tier('builtin')

describe('register', () => {
```

Material shared by several tests goes in `tests/fixtures/`, with one export in each file. All of these files belong in the mod's `tests/` folder, and a command such as `claude plugin test mods/diff` runs them.